**Q: How much type annotation is expected in a Python MCP server built with Anthropic's mcp-builder skill?**

The skill's Python MCP server guide, kept in the anthropics/skills repository, says to use type hints throughout the server code. Its example imports `Optional`, `List`, `Dict` and `Any` from `typing`, then annotates both what a function accepts and what it returns:

```python
from typing import Optional, List, Dict, Any

async def get_user(user_id: str) -> Dict[str, Any]:
    data = await fetch_user(user_id)
    return {"id": data["id"], "name": data["name"]}
```

Here the parameter `user_id` is declared as `str`, and the return value is declared as `Dict[str, Any]`, a dictionary with string keys.